In-house counsel managing a portfolio of disputes and litigators at a firm or in solo practice do different work, and Anthropic's Claude for Legal repository covers both in a single plugin. For the in-house group it offers demands, legal holds, matter intake, outside counsel status and portfolio status. Firm and solo lawyers get brief drafting, deposition prep, privilege log review, chronology building, and patent and civil claim charts. The plugin that spans these two surfaces is `litigation-legal`.